**One week of cost, day by day, for each workspace and model (Python)**

To see the first week of September 2026 as daily lines per workspace and model, further split by service tier, context window, inference geo, cost type and token type, ask for `1d` buckets and group by all seven dimensions. A `limit` of 1000 sets the page size, and the SDK fetches later pages during the loop.

```python
import anthropic

client = anthropic.Anthropic()

rows = client.beta.organization.analytics.cost.list(
    starting_at="2026-09-01T00:00:00Z",
    ending_at="2026-09-08T00:00:00Z",
    time_bucket_width="1d",
    group_by=["workspace_id", "model", "service_tier", "context_window",
              "inference_geo", "cost_type", "token_type"],
    limit=1000,
)

for row in rows:
    print(row.starting_at, row.group.workspace_id, row.group.model, row.cost.amount)
```

The method, `client.beta.organization.analytics.cost.list`, belongs to the Usage and Cost Analytics API (beta).